`session.thread_status_terminated` closes a thread to input in Claude Managed Agents (beta). Example causes are that the thread was archived or that it hit an unrecoverable error. An advisor thread has one more cause, which is the end of its consultation. For threads that belong to a workflow run, the server does the archiving itself.